**Our tooling is half Python, half Go. What's the flag that makes a Claude Tag channel read include values from the workspace and org defaults?**

Set the include-inherited flag to `true` when you read the channel. Its spelling depends on the SDK: `include_inherited` in Python, `IncludeInherited` in Go and C#, and `includeInherited` in Java and PHP. The response then holds the settings that apply in that Slack channel. In Python:

```python
client = anthropic.Anthropic()

channel = client.beta.organization.claude_tag.slack_channels.retrieve(
    "slch_011CZkZmRt4vNq8sHbYw2KdX",
    include_inherited=True,
)

print(channel.settings.instructions)
```

The first argument is the channel's `slch_` ID. You need an Enterprise Admin API key with the `read:claude_tag` scope. The Claude Tag API is in beta for Claude Enterprise organizations only.